When a task in Claude has many steps, like a sales proposal whose slides need sophisticated layouts and a narrative that runs across the deck, the user has two optional controls. One is the effort level, which is raised in the model menu. The other is the thinking toggle, which can be switched on only for models that offer it.